`https://api.anthropic.com/v1/messages` is the endpoint for a raw HTTP request using JSON outputs, the Claude API feature that formats a response to a schema. The request below carries three headers, and its bearer value is the access token from the CLI sign-in. A workload such as a CI job uses a Workload Identity Federation token instead, and a Developer API key can be sent in place of the token.

```bash
curl https://api.anthropic.com/v1/messages \
  -H "content-type: application/json" \
  -H "Authorization: Bearer $(ant auth print-credentials --access-token)" \
  -H "anthropic-version: 2026-10-21" \
  -d '{
    "model": "claude-opus-5-6",
    "max_tokens": 1024,
    "messages": [{"role": "user", "content": "Extract the name: John Smith (john@example.com)"}],
    "output_config": {"format": {"type": "json_schema", "schema": {
      "type": "object",
      "properties": {"name": {"type": "string"}},
      "required": ["name"],
      "additionalProperties": false
    }}}
  }'
```